**Our streaming client resets its idle timer only when it receives non-empty text. We counted on thinking summaries trickling in to keep it alive, but on Claude Opus 5.6 it times out while the model thinks. What should we change?**

Treat empty `thinking_delta` events as signs of progress. Claude Opus 5.6 and Claude Sonnet 5.6 don't stream thinking summaries during the thinking itself. If a `thinking` block gets a summary, the Claude Messages API delivers it once that block's thinking has finished, and a summary isn't guaranteed for every block.

A timer that waits for summary text can therefore expire on a healthy stream. Reset it on each `thinking_delta` event (the delta type for `thinking` blocks), including those whose `thinking` string is empty.